Rafael is building a support automation on the TypeScript Agent SDK. He worries that news of a finished background job could look to the model like something a customer typed, so he has been drafting a wrapper that labels such messages as machine-generated.

Claude Code adds that label already. It prepends a notice to the task notifications that it sends to the model, and the notice says that they are automated events. A task notification reports that background work, such as a `run_in_background` Bash command, a Monitor watch or a background subagent, completed, failed or was stopped.

One subkind is treated differently. For `scheduled-trigger`, Claude Code prepends a different notice that also frames the delivery as an assigned task. To see in his own code which case applied, Rafael checks `origin.kind === "task-notification"` on the `SDKResultMessage` and reads `origin.subkind`.